**Q: I assume the harness in riv2025-long-horizon-coding-agent-demo has a REST endpoint I can POST build requests to. Which URL is it?**

There isn't one. The harness, meaning the codebase that runs the agent in Anthropic's archived riv2025-long-horizon-coding-agent-demo, exposes no HTTP endpoints. Its interface has four parts:

1. **AWS Bedrock AgentCore invocation:** `invoke_agent.py` calls `bedrock_agentcore.runtime.invoke_agent()` with a JSON payload.
2. **GitHub polling:** the `issue-poller.yml` workflow polls the GitHub API for approved issues every 5 minutes.
3. **SSM parameters:** the agent reads and writes state through AWS SSM.
4. **Git:** the agent's output is commits to the `agent-runtime` branch.

The REST API in this project belongs to Canopy, the app that the agent builds.